**Troubleshooting career planning conversations with Claude**

**Symptom: you asked for coffee chat preparation and need current information about the company.**
Claude can research a company's product philosophy and competitive positioning, then build a prep sheet with questions to ask and the parts of your background worth highlighting. To draw on current information from the web, it needs Web Search enabled, so check that setting before asking.

**Symptom: you can't find the web search toggle.**
If you have the new Claude experience, no such toggle exists and nothing needs switching on. Claude runs a web search whenever one helps.

**Symptom: you attach the same resume and retell your situation in each new chat.**
Move the work into a Project. Upload the resume, your action tracker (the forward-looking plan) and your skills log (the record of completed work) to the Project Knowledge one time. From then on, any conversation started in that Project can use those files automatically, with no repeated uploads and no repeated explanation. A coffee chat prep request made there can draw on your background right away.

**Symptom: you keep asking Claude to question your thinking instead of only answering.**
Put that request in the project instructions, which govern how Claude engages and apply to all chats in the Project. For example:

> Respond like a career counselor. When I express doubts, ask clarifying questions. When I propose ideas, help me think through trade-offs.

Written once, the instruction holds for every chat in that Project, and the resulting back-and-forth refines both the plan and your own thinking.